**Q: When the MCP Inspector reconnects constantly during a churn test, does the handshake get counted in call latency? I've always assumed it must.**

**A:** Normally it doesn't. With `--load-churn`, where each worker repeatedly connects, calls and disconnects, connecting is kept out of the call latency. Sessions are reported in their own `churn` block, which holds `opened`, `failed`, `closeFailed`, `connectMs` (handshake included) and the connect `errorMessages`. Look at `connectMs` there to see what setup costs.

Your assumption holds in one case: open loop, enabled with `--load-open-loop`. In that mode each call is timed from its scheduled start, so the connect falls inside the call latency.